A computer science student has turned his lecture notes into lists of numbers that represent their meaning. He keeps them in a loose Python list and has no tidy way to ask which note best matches a question.

He is missing a vector database, a store that holds embeddings (those numerical representations of text) and searches them. The retrieval-augmented generation (RAG) lesson in the Claude Academy course "Claude with Google Cloud's Vertex AI" fills this role with a custom Python class named `VectorIndex`. It does three jobs: storing vectors, calculating distances between them using cosine similarity, and retrieving documents.

```python
store = VectorIndex()

for embedding, chunk in zip(embeddings, chunks):
    store.add_vector(embedding, {"content": chunk})

results = store.search(user_embedding, 2)
```

Here `chunks` would hold his notes, `embeddings` their vectors, and `user_embedding` the vector for his question. The class provides the basic functionality needed for storing and searching embeddings.